An agent version in Claude Managed Agents (beta) is one immutable state of a persisted agent config, the object that holds the model, system prompt, tools, MCP servers and skills. Every update that changes the agent creates another version and leaves the existing ones unaltered. Sessions, the runs that reference the agent, pin to one of these versions at the moment they are created.